**Recovering from missed webhook deliveries**

If webhook deliveries go missing, the sessions they announced are still waiting in the self-hosted environment's work queue. One later delivery is enough to pick them all up, provided the handler empties the whole queue every time it is called. This is how the Modal demo in Anthropic's `anthropics/claude-quickstarts` repository is built: its app `modal_sandbox_webhook.py` drains all queued work per delivery, treating the `session.status_run_started` webhook as nothing more than a signal to wake up.